**Q: Is REVIEW.md just a filter applied at the end, or does it influence how Code Review looks for problems? And does it replace the built-in guidance?**

It takes part throughout the review, and it works alongside the defaults. In Claude Code's Code Review, the agents that find issues receive the contents of `REVIEW.md` as your repository's review instructions, and so do the agents that verify those issues. They get it together with Code Review's default review guidance.

The step that writes the final review also consults `REVIEW.md`, before it settles severity and writes the summary. Your instructions therefore reach the finding stage, the verification stage and the final write-up. The file changes what a review finds and reports, but the format of the review stays the same.